**I've built formative assessments for years, and I'm curious how the k12-check-for-understanding skill handles prior-grade content. Does the check say which earlier standards a struggling student might be missing?**

It does, in the `Prerequisite standards` row of the meta block, the labeled rows describing a math check. The skill's math reference, in Anthropic's k12-teacher-skills repository, has Claude list the 1–3 most relevant backward-progression standards, meaning earlier standards that lead up to the one being checked. Each appears as a code plus a short gist.

There is also a consistency requirement. These must be the same codes to which the teacher guide routes prerequisite-gap responses, the answers showing that prior-grade content is not yet secure. In the guide, such a response routes to a named prior standard code, never to "review earlier work."